Earlier `cache_control` breakpoints in a multi-turn Claude API conversation remain valid read points for prompt caching. A read point is a position up to which a later request can read cached content. Each new turn gets a breakpoint on its last content block, and the older ones stay readable, so cache hits accrue incrementally as the conversation grows.